Priya maintains a Claude Code plugin that tracks a long coding task. After each round her script must save a new iteration count, pull request number and status, without risking a corrupted file.

The plugin-settings skill in the plugin-dev toolkit (repository anthropics/claude-plugins-official) covers this case. Such state lives in the YAML frontmatter, the block between `---` lines at the top of a `.claude/plugin-name.local.md` file. Its parsing guide changes several fields with one `sed` call that carries multiple `-e` expressions, writes the result to a temp file, and moves that file over the original. The guide says to always pair a temp file with an atomic move to prevent corruption.

```bash
TEMP_FILE="${FILE}.tmp.$$"

sed -e "s/^iteration: .*/iteration: $NEXT_ITERATION/" \
    -e "s/^pr_number: .*/pr_number: $PR_NUMBER/" \
    -e "s/^status: .*/status: $NEW_STATUS/" \
    "$FILE" > "$TEMP_FILE"

mv "$TEMP_FILE" "$FILE"
```